**Q: Want Claude Sonnet 5.5 to just answer without pondering first. What do I send?**

Use the `between_tools` thinking type:

```json
{
  "model": "claude-sonnet-5-5",
  "thinking": {"type": "between_tools"}
}
```

The familiar `{"type": "disabled"}` fails on this model with a 400 that begins `To turn thinking off on this model, send "thinking": {"type": "between_tools"} instead of {"type": "disabled"}.` With `between_tools`, Claude Sonnet 5.5 does not think before responding. Your parser should still handle thinking blocks, because the short updates that the model writes between tool calls come back in that form. Keep effort at `high` or below with this setting. Alternatively, leave thinking on and choose a lower effort.